A content editor on a Mac asked Claude to keep her style-check routine for reuse and to set up a weekly run of it. Both things happened without a confirmation dialog, and she asked her administrator whether something was misconfigured.

She was working in Auto mode in the Claude tab of Claude Desktop on 3P (third-party). In that mode on macOS and Linux, the safety classifier rather than a prompt decides whether three of Claude's own actions go ahead: saving a skill, opening a folder by its path, and creating, changing or deleting a scheduled task. A scheduled run is treated differently and still asks before it creates, changes or deletes a scheduled task. The organization's `"ask"` and `"blocked"` values in `toolPolicy`, its per-tool approval setting for managed MCP servers, still apply.